Claude's current lineup and the legacy Claude Opus 4.8 rank as follows by base price, shown as input / output per million tokens:

| Model | Price |
| :-- | :-- |
| Claude Fable 5.2 | $8 / $40 |
| Claude Opus 4.8 (legacy) | $5 / $25 |
| Claude Opus 5.6 | $4 / $20 |
| Claude Sonnet 5.6 | $2 / $10 |
| Claude Haiku 5.5 | From $0.10 / $0.50 |

Every one of the five has a 1M-token context window and a 128K-token max output on the synchronous Messages API.